`inference_data_privacy` is a block of the `anthropic_beta_workspace` resource in the Anthropic Terraform provider, and using it requires `efs-2026-10-01` in `betas`. It has three optional members: `human_review`, `safeguards_storage`, and `transcripts_storage`. The `safeguards_storage` member takes one of three nested attributes, `external`, `internal`, or `none`.

```terraform
inference_data_privacy = {
  safeguards_storage = { internal = {} }
}
```